Before approving a rollout, a security reviewer named Ingrid asks the infrastructure team exactly which ways out of the Claude Code session machines were tested.

The machines are self-hosted runners behind the self-hosted Agent Proxy (public beta), and the team ran the egress check script, `egress-check.sh`, on a throwaway runner. Among its checks, it confirms that these paths are blocked:

- name lookup of example.com
- DNS over TCP and UDP to port 53 on `DNS_IP`, the resolver's address
- outside IPv4 at 1.1.1.1 port 443, and outside IPv6 at 2606:4700:4700::1111 port 443
- ping to 1.1.1.1
- `UPSTREAM`, an internal host that sessions call

Three more depend on values that can be `none`. `NODE` adds the node or host addresses, `KUBE_API` adds the Kubernetes API plus ping to 127.0.0.1, and `LOCAL_SSH` adds local SSH. Ingrid asks which were set to `none`.